**Our feed shows approvals turned on for a repo named "*". Is that a bug, and does it force Claude Approvals on everywhere?**

It isn't a bug, and it doesn't force anything. In the Compliance API's `claude_code_review_repository_updated` activity, `approvals_enabled` reports whether Claude Approvals is turned on after the change. Normally that refers to the single repository named in the activity. When `repo_name` is "*", the value covers all repositories of the GitHub organization:

```json
{
  "type": "claude_code_review_repository_updated",
  "repo_name": "*",
  "approvals_enabled": true
}
```

(Other fields are omitted here.) A value of true doesn't override an off saved at another level. The levels are the repository, its GitHub organization and the whole Claude organization, so a repository with its own saved off stays off despite this event.